Typed models come first for a developer at a music school who is storing Claude's per-channel Slack configuration in a database. She needs the shape of a channel record before she writes any columns.

Reading a channel from the Claude Tag API (beta, Claude Enterprise organizations only) with `include_inherited` set to `true` returns these fields:

- `type`, which is `slack_channel`
- `id`, the API's own `slch_` ID
- `slack`, holding Slack's `workspace_id` and `channel_id`
- `settings`, holding `enabled`, `instructions`, `model`, `environment_id`, `guest_policy` and `reply_mode`
- `sources`, keyed by those same six settings and naming where each value comes from
- `created_at` and `updated_at`

Her schema should allow for varied value shapes. A response can carry `"guest_policy": { "type": "restrict" }` as an object, and `environment_id` and `reply_mode` can be `null`.